Twelve regional crews at a moving company each have a Slack channel, and Claude should reach the same estimating tools in all twelve. Separately, the Quebec channel wants Claude to write its replies in French, with no new tools involved.

These needs map to two different parts of Claude Tag. For the estimating tools, use a Bundle, a named set of access with optional instructions for Claude. Bundles are meant for giving Claude identical access in several channels or across a whole workspace, and for updating the instructions that accompany a set of tools, such as a new rule about how to use the estimator.

The French request is only an instruction for one channel, so the fit is a change to Claude Tag settings rather than a Bundle. Bundles are attached through the Claude Tag API, which is in beta and limited to Claude Enterprise organizations.